# How to build a container image for the Claude apps gateway

The Claude apps gateway runs from the native `claude` binary in the standard Claude Code release, and you build the container image around that binary yourself.

**1. Download a pinned Linux build.** The URL pattern is `https://downloads.claude.ai/claude-code-releases/<version>/<build>/claude`. Take `<version>` from the Claude Code changelog. For `<build>`, use `linux-x64` or `linux-arm64` to match the image architecture, and append `-musl` if the image is musl-based. Release `2.1.309` for an x64 glibc image is at:

```
https://downloads.claude.ai/claude-code-releases/2.1.309/linux-x64/claude
```

**2. Verify the file** against the GPG-signed `manifest.json` of the same release.

**3. Make it executable and copy it into the build context.**

```bash
chmod +x claude
```

When your builds can't reach the release host, mirror the release into your internal registry. Pin the version that your fleet runs.

**4. Check the C library.** The image needs glibc, or musl if you downloaded a `-musl` build. Nothing else is dynamically linked.

**5. Provide a writable state directory.** Any user can run the gateway, but a minimal image has no writable home. Point `CLAUDE_CONFIG_DIR` at a writable path, such as `/tmp/.claude`.

**6. Set the container command.**

```bash
claude gateway --config /etc/claude/gateway.yaml
```

Mount `gateway.yaml`, the configuration file that the gateway reads at boot, as read-only, and pass secrets in as environment variables. Once started, the gateway listens on the port given by `listen.port`, which is `8080` unless you change it.